**Q: If a Notion MCP server is attached, won't every message that mentions Notion set off a tool call?**

No, mentioning the service is not the trigger. With the MCP connector, the beta Messages API feature for remote Model Context Protocol (MCP) servers, supported models such as `claude-opus-5-6` do not call an MCP tool for general knowledge questions about a connected service. Compare two messages sent with a Notion server attached:

| User message | What Claude does |
| --- | --- |
| "how do Notion databases work?" | Answers directly |
| "what's in my Projects database?" | Calls the tool |

The first asks how the product works in general, while the second maps to something a tool on the server can do. To change how readily Claude calls MCP tools, steer it through your system prompt.